`financial-statements` is a skill in the Finance plugin for Claude. It generates three statements: the income statement, the balance sheet and the cash flow statement, with period-over-period comparison and variance analysis. The listing suggests using it when preparing a monthly or quarterly P&L (profit and loss statement) or when closing the books, and says all outputs should be reviewed by qualified financial professionals before use in reporting or filings.